**Q: I went past my Claude limit, got billed for extra usage, and only then noticed I had a limit reset sitting there. If I use it now, I get that money or those credits back, right?**

No. A limit reset doesn't refund extra usage you've already been billed for, and it doesn't change your usage credit balance. What it does is restore usage according to its type: a five-hour reset refills the five-hour session limit, a weekly reset refills the weekly usage limit, and a Fable limit reset returns weekly usage spent on Fable models and refills the five-hour limit if your account has one. The charge you already incurred stands, and your credits stay at the same balance after the reset.